Two of the three values in the message that a server signs for a Zoom RTMS handshake arrive in the webhook payload; the remaining one, the client ID, is an app credential. The payload carries the meeting UUID (for meetings and webinars) or the session ID (for Video SDK), and it carries the stream ID. According to the Zoom plugin's RTMS guide, the field to read for the stream ID is `rtms_stream_id`, which becomes `streamId` in the message:

```javascript
const message = `${clientId},${idValue},${streamId}`;
```